**`claude gateway` and unusable `desktop:` policy keys**

`claude gateway` became stricter about its policy in Claude Code 2.1.300, released October 14, 2026. If a `desktop:` policy key is one that Claude Desktop cannot use from a gateway, the command stops at start and names the key. Earlier versions handled that situation by starting anyway and showing a warning.

```bash
claude gateway
```